**Keeping decided work out of the unbid book**

Work that has been ruled on should not reappear in a plant's unbid book as though it were still waiting on the customer. For that reason, stale checks in Anthropic's claude-for-manufacturing plugin all skip any inquiry an estimator has turned down. They recognize it by the `bid_decision_state` field, which records whether a human has ruled, holding the value `declined`. The rule belongs to the plugin's intake form contract, which holds that staleness never applies to a decision.